**Q: We had Claude Code plugins fully locked down with `"strictKnownMarketplaces": []` for a while, then relaxed the policy to allow the official marketplace. Machines from the lockdown period still don't have it. How come?**

Claude Code remembers a blocked attempt. If a machine ever ran under a policy that blocked the official plugin marketplace, such as your empty `[]` allowlist, Claude Code records that and doesn't retry after the policy changes. The machine registers the official marketplace again only through an `extraKnownMarketplaces` entry, an `enabledPlugins` entry for one of its plugins, or a manual `/plugin marketplace add`. For a fleet, you can put the first option in managed settings:

```json
{
  "extraKnownMarketplaces": {
    "claude-plugins-official": {
      "source": { "source": "github", "repo": "anthropics/claude-plugins-official" }
    }
  }
}
```